**`response.response` in the LlamaIndex multi-document agents notebook**

The `.response` attribute holds the final answer text of a query in the Claude Cookbook tutorial "Multi-document agents" (published March 2, 2024), a Python notebook that uses LlamaIndex with one ReAct agent per city document. It belongs to the object that `query_engine.query(...)` returns. The notebook places that text inside an HTML paragraph with a 20px font size and renders it with `HTML` and `display`, both imported from `IPython.display`.

```python
from IPython.display import HTML, display

response = query_engine.query("Who and when was Houston founded?")
display(HTML(f'<p style="font-size:20px">{response.response}</p>'))
```